**Finding a Notion block's content**

To locate the content of any block returned by the Notion API, read its `type` and then look up the key with that same name, because the payload is stored there. Six other fields are present no matter what kind of block it is: `object` (set to `"block"`), `id`, `type`, `has_children`, `created_time` and `last_edited_time`. This shared structure of the Notion block object is documented in the notion-api skill, which belongs to the Notion plugin in Anthropic's claude-tag-plugins repository.